A bike-share operator runs the Claude Enterprise MCP tunnel for its fleet dashboard on Helm, with a server certificate it supplied. The developer has deployed a certificate from a new certificate authority (CA) and needs to be sure that nothing still presents the previous one before she moves on.

Restarting the deployment in each cluster stops the old certificate from being served. With the default install name `mcp-tunnel`:

```bash
kubectl -n mcp-tunnel rollout restart deployment/mcp-tunnel
```

She then waits for two things: the rollout ends, and this listing shows no old pod.

```bash
kubectl -n mcp-tunnel get pods -l app.kubernetes.io/component=gateway
```

Both must hold in every cluster, because revoking the old CA makes requests fail immediately on an install that still uses it. Installs made with `kubectl apply` or Kustomize follow these Helm steps too. A tool-call test of the tunnel comes next.